A front-end developer at a real-estate agency wants a video call in a panel beside each property listing. He pasted Zoom's script tags into the page and got a full-page meeting with callback-style code instead.

The `build-zoom-meeting-sdk-app` skill in the Zoom plugin in Anthropic's anthropics/knowledge-work-plugins repository explains why: the Zoom Meeting SDK for web has different APIs depending on how it is distributed.

| Distribution | Global Object | View Type | API Style |
|---|---|---|---|
| CDN (`zoom-meeting-{ver}.min.js`) | `ZoomMtg` | Client View (full-page) | Callbacks |
| npm (`@zoom/meetingsdk`) | `ZoomMtgEmbedded` | Component View (embeddable) | Promises |

Client View is Zoom's full-page UI, while Component View embeds the meeting in a div. His script tags loaded the CDN build, so he received `ZoomMtg`. For a side panel he needs the npm package `@zoom/meetingsdk`, whose `ZoomMtgEmbedded` object works with promises.